Samir is building a table of extra identity checks for his security team, with a column for the device involved. Many rows come out blank in that column, and he suspects his export is dropping data.

Blanks there are expected. In the Claude Compliance API feed (`GET /v1/compliance/activities`), the `step_up_authentication_succeeded` and `step_up_authentication_failed` activities record additional identity checks that passed or failed. Both have an optional, nullable `trusted_device_id` field with values like `"tdev_..."`. On a success it identifies the trusted device that was used, and on a failure it identifies the trusted device that the attempt referenced. It is present only for the device key method.

Samir should therefore look for the field only when `method` is `"device_key"`. A row whose `method` is `"webauthn"` has no trusted device id to show.